**From trial rule to standing rule in Claude Tag**

Not sure yet whether a rule such as "keep replies under six lines" suits a channel? Say it to Claude there, and Claude Tag will store it and start following it. A rule that proves itself should then be promoted to the channel instructions, the person-written rules that apply in every thread. Someone who cannot edit those instructions can ask the person who manages Claude Tag for the channel to do the promoting. During the trial the rule lives in memory, which holds it less firmly than instructions would.